**Where's the unarchive method for memory stores? I've looked all through the Python client and can't spot it.**

You won't find one, because none exists. Archiving a memory store in Claude Managed Agents (beta) is a one-way operation. It has two effects: the store becomes read-only, and new sessions can no longer attach it. Both are permanent, so make this Python call only for a store whose ID (`store.id`) you no longer need to write to or attach to a new session:

```python
client.beta.memory_stores.archive(store.id)
```

Archived stores also drop out of the default store listing; pass `include_archived=True` to `client.beta.memory_stores.list()` to see them.